Just 1.7% of Claude Fable 5.2's turns ran past 16,384 tokens on Anthropic's internal repository tasks when more room was available. Even so, limiting each response to 16,384 tokens stopped 85% of that model's attempts. The gap exists because a single oversized turn terminates the whole attempt, however short the other turns were. Typical turn length is thus a poor guide when choosing the Claude API parameter behind this limit, `max_tokens`.